A property manager's app sorts tenant repair requests by urgency using the Claude API. Its developer ranks candidate setups in a simple list: every setting of the small model first, then every setting of the larger one, assuming cost climbs steadily down the page.

That ranking is only partly safe. In a model × effort grid, each row is one model tier and each column is an effort notch. Inside a row, cost rises with effort, so the ordering holds there. Across tiers, the measured cost bands can overlap, and a larger model's low-effort cell may cost less than a smaller model's higher-effort cell. Stronger models tend to spend fewer tokens on the same task, which is how they can win on cost.

She can trust the left-to-right order within a tier. Comparisons between tiers need costs measured on her own eval of repair requests.